`verifyZoomWebhook`, the webhook check in the Zoom plugin's Scribe batch example, ends by comparing two values: `signature`, the one that was received, and `expected`, the one that the function computed from the timestamp, raw body and secret. It converts each to a buffer with `Buffer.from`, passes both to `timingSafeEqual` from the `crypto` module, and returns the result.

```js
return crypto.timingSafeEqual(Buffer.from(signature), Buffer.from(expected));
```